Lex from SigmaStudioz is credited with a Claude marketplace plugin that contains a single skill for finding an early-warning signal before damage lands. That skill is named `what-if-the-lookout-built-this`, and the plugin that holds it is called What If the Lookout Built This. The page for it sits at claude.com/marketplace/plugins/what-if-the-lookout-built-this, where the skill is the only item under "What's included."